**Preparing flowcharts for a process that will change**

A flowchart drawn once is a static snapshot, and it falls out of date when the procedure behind it changes. For a diagram that evolves with the organization, Claude should have the process documents and the team's flowchart standards to work from. The way to arrange this is to set up a Claude Project devoted to process mapping and upload both to Project Knowledge.